When picking a value for the `model` parameter of a Messages API request, a developer can leave one question off the list: whether that model can return the document passages that support its claims. All Claude models can. A tool that answers questions about meeting notes could run on `claude-opus-4-8` or on `claude-fable-5-2` and, with the feature enabled on the document, receive supporting passages from either. The feature that supplies them is called citations.